**Whitespace and indentation count in a text replacement**

When Claude edits a file by substituting one string for another, an approximate match is not enough. The text being replaced has to be identical to what the file contains, down to spaces and indentation. For a span covering two lines, the newline and the second line's indent are included. This exact-match requirement applies to `old_str`, the parameter of the `str_replace` command in the Claude Messages API text editor tool (`str_replace_based_edit_tool`).

```json
{
  "command": "str_replace",
  "path": "primes.py",
  "old_str": "    if n <= 1:\n        return False",
  "new_str": "    if n < 2:\n        return False"
}
```